Tests for a text-adventure game feed canned Claude replies through a hand-written handler function plugged into a fake transport, with no mocking library involved. The developer upgrading to the `anthropic` Python SDK 1.x has heard that HTTP mocks need a process-wide workaround and asks whether his do.

They do not. `httpx2.alias_httpx()`, which redirects `import httpx` for the whole process, is the fix for tools that patch `httpx`, such as `respx`. A transport-level fake, where the client is given a mock transport directly, needs only the import swap from `httpx` to `httpx2`, the fork that 1.x uses.

```python
import httpx2
from anthropic import Anthropic

def handler(request: httpx2.Request) -> httpx2.Response:
    ...

client = Anthropic(
    http_client=httpx2.Client(transport=httpx2.MockTransport(handler)),
)
```

The swap itself is required, because an old `httpx` client passed as `http_client=` raises `TypeError` at construction.